The Zoom Marketplace API, as counted in the Zoom plugin's reference file `marketplace-apps.md` in Anthropic's knowledge-work-plugins repository, has 27 endpoint operations. They are spread across 19 path templates, since one path such as `/marketplace/apps/{appId}` can accept several HTTP methods. The operations are grouped under 3 tags, the labels that sort endpoints into groups: App holds 23 operations, Apps holds 1, and Manifest holds 3.